**Why does the breakdown chain's output spell out how it matched the downtime? Wouldn't a note about possible double counting do?**

Not according to the breakdown-to-next-report skill in the Claude for Manufacturing plugin. Its reason is that flagging a possible double count without stating the match rule leaves the reader to reconcile it. A diagnosis record and a downtime row from the MES (manufacturing execution system) describe the same stoppage, so the skill requires two lines in its output. One is "Matched the diagnosis record to MES row <asset, started_at> on asset plus start time" and the other is "counted once." The first states the rule used, and the second confirms the result.